Homeowners using a solar installer's quoting agent sometimes go quiet for an hour and then reply with their roof measurements. The developer sees the worker let go of these conversations and plans to open a fresh session for each late reply.

She can keep the original. In Claude Managed Agents (beta), a self-hosted worker, the process that runs tools on your infrastructure, finishes with a session in three cases:

* The session ends.
* You stop the session's work item.
* The session remains idle for the worker's idle limit, which is 60 seconds by default.

The third case releases the worker but leaves the session open. Sending the session a new event, such as the homeowner's message, causes a worker to claim it. That may be the same worker or a different one, and whichever claims the session downloads the attached memory stores again.